The operations lead of a training company has two requests for his engineer. Learners should see chat messages and mute indicators live on a custom class page, and a server job should run once each class ends. He assumes one mechanism will do both.

According to the guide "Retrieve Meeting Details and Subscribe to Events" in the partner-built Zoom plugin (repository anthropics/knowledge-work-plugins), the two jobs fit different event sources. Zoom Meeting SDK events cover participant, audio/video, chat and recording events, and they suit in-meeting UI updates, so they serve the live class page. Zoom webhooks and WebSockets cover meeting lifecycle and participant events, such as `meeting.started` and `meeting.ended`, and they suit backend processing, so they serve the job that follows each class. Participant events appear in both groups.